**Decision guide: does Anthropic's "Evals for AI Agents" webinar fit your team?**

"Evals for AI Agents: How Product Builders Get the Most Out of Every New Model" is an on-demand session on claude.com in which Anthropic's Applied AI team covers the evaluation of AI agents. The questions below match a team's situation to what Anthropic says the session contains.

**Is your product an agent rather than a single prompt?** Anthropic locates the hard part of evaluation here. Today's products, in its account, go through several steps before output reaches a customer, including tool calls and context retrieval, and every step can fail differently. The webinar shows how teams working with Applied AI evaluate such agents end to end.

**Do you rely on single-turn evals?** The session teaches why evals of a single turn miss most of an agent's failures, and what to measure in their place.

**Are you without an eval set so far?** One learning goal is building a first set out of real production failures.

**Do you have to judge a new model release?** Viewers learn how to decide quickly whether adopting it is worthwhile for their product, and see how the teams Applied AI works with make the call on switching.

**Do you want confidence about quality?** The webinar also shows how those teams stay confident that their product meets the level of performance customers expect.

**Do you want cases from practice?** The examples are real ones, taken from startups that build on Claude.